**Q: Am I right that BCG credits the early wins with AI agents to narrow, tightly scoped ones rather than autonomous ones?**

That matches what Boston Consulting Group (BCG) said in Anthropic's 2026 State of AI Agents report. BCG attributed early successes to constrained agents, which it described as systems designed for specific, bounded tasks. Autonomous agents, in its view, promise more scalability and flexibility and have the capacity to change how companies operate, with the condition that they are built well. BCG also forecast that, with low-value experimentation in the past, 2026 will mark the shift to agents driving measurable impact on business results beyond coding.